**A session walkthrough: one afternoon on Claude Code 2.1.246**

This account follows a developer who uses Claude Code through Bedrock, shortly after version 2.1.246 shipped on August 25, 2026.

At launch, a warning appeared about one of her permission rules, `Bash(git * main)`. The release had added a startup warning for Bash allow rules whose wildcard comes before the subcommand, because such a rule also matches options placed ahead of that subcommand. She noted the rule for a rewrite.

She had started in the wrong repository, so she moved with `/cd`. The new directory's project settings, hooks, skills and agents took effect right after the move. Its `.mcp.json` servers did too, once she answered the usual approval prompt. On earlier versions these items had applied only on `--resume`.

Later, Claude started `/code-review` without her typing the command. Version 2.1.246 had extended Claude's ability to start it on its own to Bedrock, Vertex AI and Foundry, to sessions through the Claude apps gateway, and to sessions with telemetry or non-essential traffic disabled.

Before leaving her desk she set a `/goal` that involved long-running background work. When she returned, the idle session had started three check-ins and no more. This matched the new limit of at most three check-ins per goal for an idle session. She typed a short message, and that message allowed three more check-ins.